**Q:** Claude Desktop SSH resume fails with "Resumed sessions need Amazon Bedrock's own address, which isn't set on the host." Easiest fix is adding more entries to `allowedProviders` on the host, right?

**A:** No, leave that list alone unless a new session fails too. `allowedProviders` is the provider list in the host's managed settings, and a failure that only affects resumed sessions isn't a reason to widen it. Look at the launcher's proxy or gateway routing and the SSH user's `AWS_ENDPOINT_URL` variables instead.

If a new session on that host does also fail, add the provider that is in use to the list. Even then, add no provider other than `bedrock` and `mantle`.